A pull request at an online bookstore deletes a Slack channel's block from Terraform. The author's note says it is harmless: an admin set Claude up in that channel long ago, and Terraform only imported it afterward.

The note is wrong. The block is an `anthropic_beta_claude_tag_slack_channel` resource from Anthropic's Terraform provider, which calls the Claude Tag API (beta, Claude Enterprise organizations only) to manage Claude in Slack. Destroying this resource removes the channel from Claude Tag, and the removal can't be undone. It deletes the channel's settings, sessions, memory, and other Claude Tag data, even when Terraform didn't set the channel up.

The reviewer should ask what the author wants. If the goal is only to take the channel out of Terraform, a `removed` block with `destroy = false` keeps it in Claude Tag. A true removal takes two applies, because the resource has deletion protection.